Custom subagents in Claude Code are user-defined specialist agents stored as markdown files. Files in `.claude/agents/` are project-level and shared with the team, while files in `~/.claude/agents/` are user-level and available across all projects. Each custom subagent gets its own system prompt and tool permissions, and it can optionally have its own model.